The Claude for Microsoft 365 sidebar, where users work with Anthropic's Claude inside Excel, PowerPoint, Word, and Outlook, supports dictation and connectors. Dictation lets a user talk to Claude instead of typing. Connectors pull in context from outside sources, and they are accessed directly from the sidebar.